**Connecting an expired signing key to its replacement**

Rotating an in-memory signing key expires the old key and creates a new one, and the Claude Compliance API ties the pair together with a `key_group_identifier`. The same record lists the expired key as `old_signing_key_id` and its replacement as `new_signing_key_id`. Its `algorithm` field describes the new key rather than the old one. In the feed at `GET /v1/compliance/activities`, a rotation of this kind has the type `platform_signing_key_rotated`.